**Q: To keep Claude Fable 5 honest, should I have it hedge everything in its status updates? "Probably fixed", "should work", that kind of thing?**

Blanket hedging isn't the goal, because faithful reporting includes stating success plainly. The instruction for Claude Fable 5 handles three outcomes differently. Failed tests get reported along with their output. A skipped step gets reported as skipped. Work that is both done and verified gets stated without hedging:

```text
Report outcomes faithfully: if tests fail, say so with the output; if a step was skipped, say that; when something is done and verified, state it plainly without hedging.
```

For work that hasn't been verified yet, ask for an explicit statement that it is unverified, which tells you more than a vague "probably". This matters most on long autonomous runs.